**I came across "World Monitor" while browsing Claude plugins. What is it, and where does it get its information?**

World Monitor is a plugin listed in the Claude marketplace. Its listing describes it as "Source-backed global intelligence in Claude," which means information about world affairs that comes with the sources behind it. The data is drawn from the World Monitor MCP server, so that server is what supplies the plugin's material when you use it inside Claude. The listing names world news briefs and country risk among the things the server provides. It also says the plugin includes skills that keep sources, observation times and data gaps in every answer.